**Checking, fixing and writing up reserves in the right place**

An actuary preparing a state filing has three jobs: find what is wrong or has moved in the reserve workbook, repair the workbook, and explain the movements in a memo. Claude Academy's insurance reserve review assigns each job its own tool. Finding problems comes first, through formula validation and prior-period comparison in a Claude Cowork conversation. Repairs need the file open, so they belong in the Claude for Excel add-in. Writing the filing narrative is the job of the Claude for Word add-in.